Effort is a per-request level on the Claude API, and lowering it gives up quality for lower cost and faster responses. On long coding tasks in Anthropic's tests, `medium` cost about 30% to 52% less than `high`, and `low` about two thirds less. Scores fell by up to 34 points depending on task and model, and by 3.3 points on one research agent. Re-running only failed tasks at higher effort cost about 40% less than running everything at `high`, with the same pass rate or a slightly better one.